Tool use on the Claude API never involves the model running anything on its own. Claude emits a structured request for an operation. The developer's code, or Anthropic's servers, then carries out that operation, and the result flows back into the conversation. The model asks for work and reads the outcome, while execution happens outside it.